# How to write an adapter so downstream code survives the analytics move

Suppose many scripts in a Claude Enterprise organization consume records built from the legacy `user_cost_report`. A thin adapter can fetch from the beta Usage and Cost Analytics API and hand them the same flat records.

**1. Leave the plumbing alone.** The key, the cursor rules and the organization-level rate limit are unchanged. The only new header is `anthropic-beta: analytics-usage-cost-2026-08-24`, which the Python SDK sends for you.

**2. Translate parameter names.** Map `user_ids[]` to `actor_ids[]`; the tagged `user_...` IDs pass through untouched. Map `bucket_width` to `time_bucket_width`, which takes the same values. The new parameter is optional, while `usage_report` and `cost_report` defaulted to `1d`, so callers that relied on that default need `1d` sent explicitly.

**3. Flatten the rows.** Results of `client.beta.organization.analytics.user_cost_report.list(...)` exposed `row.actor.user_id` and `row.amount`. A new row has its own `starting_at` and `ending_at`, keeps dimensions in `group`, and keeps metrics in `usage` or `cost`. For rows from `client.beta.organization.analytics.cost.list(...)` grouped by `actor` and `product`:

```python
def flatten(row):
    actor = row.group.actor
    if actor is not None and actor.type == "user_actor":
        return {
            "user_id": actor.user_id,
            "product": row.group.product,
            "amount": row.cost.amount,
            "from": row.starting_at,
            "to": row.ending_at,
        }
    return None
```

**4. Handle the changed product value.** Claude Tag usage arrives as `product: "claude_tag"`. Consumers that compare against the legacy `"claude-tag"` must be updated, or the adapter must convert the value for them. Outgoing `products[]` filters need no edit, since either spelling is accepted.